Laundromat customers text a bot to learn which machines are free. Over time the bot has been configured for Claude Haiku 4.5, Claude Sonnet 4.5 and Claude Opus 4.5, and the new maintainer wants to know how the fixed cost of offering the machine-status function differs among them.

In tokens, it doesn't differ. The Claude API automatically includes a tool use system prompt in requests that provide `tools`, and all three models add 496 tokens when `tool_choice` is `auto` or `none` and 588 when it is `any` or `tool`. The status tool's definition and the call and result blocks come on top. Availability is where the three part ways: Claude Sonnet 4.5 is retired, except on Amazon Bedrock (bedrock-runtime). The maintainer can keep that configuration only if the bot reaches the model there.